**Q: There are two storage fields on an EFS workspace, so I figured I'd keep things tidy with one bucket for safeguards data and another for transcripts. Any downside?**

Yes, and it's a reason to drop the plan. When you create an Enterprise Frontier Safeguards (EFS) workspace with the Claude Platform Admin API, point `safeguards_storage` and `transcripts_storage` at the same bucket. If the two fields name different buckets, Transcripts and Safety Cases might not arrive. Transcripts are readable copies of prompts and responses. The Claude Console flow follows the same pattern: there you select your bucket for both storage settings. Make sure that the bucket you choose can receive Transcripts and Safety Cases.